**Q: A blog post told me to call one method to get Claude's last message from the tool runner. My backend is Java. Does that advice carry over?**

It doesn't carry over. Python's tool runner has `until_done()`, but the Claude Java SDK offers no such shortcut for `BetaToolRunner`, the beta helper that runs your tools and feeds their results to Claude. In Java you iterate until the runner is exhausted and remember the most recent message:

```java
BetaMessage finalMessage = null;
for (BetaMessage message : runner) {
    finalMessage = message;
}
for (BetaContentBlock block : finalMessage.content()) {
    block.text().ifPresent(textBlock -> IO.println(textBlock.text()));
}
```

Here `runner` is the `BetaToolRunner` built with `client.beta().messages().toolRunner(...)`. Each pass overwrites `finalMessage`, so after the loop it holds the last message Claude sent.